**Data and guidance behind the operations sections**

Sample size calculation results, intervention metadata, the clinical research summary and the protocol drafted so far provide the data for a protocol's Sections 8-11. Structure and regulatory requirements come from a different place, the protocol template that was selected. The output is tailored to the particular intervention and indication. Combining these inputs is the synthesis task in Step 4 of Anthropic's clinical-trial-protocol skill, published in anthropics/healthcare.